**Which field tells me who set the pin?**

*Claude Enterprise Plugins API: my CI should decide what members get. I want to skip the promote call when the right version is already live, unless the pin came from claude.ai. What do I check?*

There is nothing to check, because no field records where a plugin's pin (its fixed served version) was last set. Drop the skip logic. On every run, call `POST /v1/organizations/plugins/{plugin_id}` with the version you want served, including when it is already the served one.

The repeat call has two effects when it succeeds. The pin counts as set through the API again, so a version an administrator saves in claude.ai stays unserved until chosen. It also cancels any wait, meaning a stored version waiting on its content scan before being served.